**`package.json` for the TypeScript MCP weather server**

`package.json` in the TypeScript Model Context Protocol (MCP) weather server quickstart gets updated after `npm init -y` to add `"type": "module"` and a build script. It also maps the `weather` name under `bin` to `./build/index.js` and lists `build` under `files`. The `build` script first compiles with `tsc` and then sets mode 755 on `build/index.js`.

```json
{
  "type": "module",
  "bin": {
    "weather": "./build/index.js"
  },
  "scripts": {
    "build": "tsc && node -e \"require('fs').chmodSync('build/index.js', '755')\""
  },
  "files": ["build"]
}
```